Finding material in a Reader library from Claude involves `reader_search_documents`, `reader_list_documents` and `reader_get_document_details`. Adding a document uses `reader_create_document`, moving documents uses `reader_move_documents`, and editing document metadata in bulk uses `reader_bulk_edit_document_metadata`. All six document tools belong to Readwise, the Claude marketplace plugin that gives Claude access to a user's Readwise highlights and Reader documents.